Building a classifier on Claude can be planned as a sequence of four questions. What labeled data is available for building the system and for assessing it? How should the prompt be structured? How will relevant examples be found and handed to the model? How well does the finished system perform? The answers correspond to data preparation, prompt engineering, implementing retrieval-augmented generation (RAG), and testing and evaluation, which are the four steps laid out in the Claude Cookbook guide "Classification with Claude" (May 19, 2024) for its insurance ticket example.